`bin/output/audio` and `bin/output/video` are the output directories that the Zoom plugin's Video SDK Linux guide says to create for raw data capture with the Zoom Video SDK for Linux. The guide, in anthropics/knowledge-work-plugins, notes that they are placed relative to the location of the binary. A single command makes both:

```bash
mkdir -p bin/output/audio bin/output/video
```